**Q: If I add a class mid-year in the law-student plugin, what else changes?**

Three other skills are affected, according to the `customize` skill of the law-student plugin in Anthropic's claude-for-legal repository. `/outline-builder` will scaffold a new outline for the class. `/flashcards` will add a new subject bucket for it. `/cold-call-prep` will ask for a seat and a topic when you invoke it for that class. You add the class by running `/law-student:customize`, which updates an existing study profile, and the skill has Claude explain these downstream effects before it confirms the change with you and writes it to the config.